Anthropic's "Skills explained" guide demonstrates how Claude's building blocks combine by assembling an example research agent for competitive analysis. Step 1 sets up a "Competitive Intelligence" Project holding industry reports and market analyses, competitor product documentation, customer feedback from a CRM, previous research summaries and project instructions. Step 2 enables Model Context Protocol (MCP) servers for Google Drive, GitHub and web search. Step 3 creates a Skill named "competitive-analysis."